**403 / Permission denied in the TRES MCP GraphQL API**

A 403 or "Permission denied" error appears in the error-handling table of the tres-settings-management skill, which is part of the TRES Finance plugin for Claude Code. According to the skill, this error means that the user lacks the `admin:*` permission. The resolution it lists is to contact the organization's admin so that access can be granted.